`MemorySyncInterval` in Go, which Python calls `memory_sync_interval` and TypeScript calls `memorySyncIntervalMs`, sets a floor on the time between two memory store syncs by a self-hosted Claude Managed Agents worker (beta). Its default is 15 seconds and its minimum is 5 seconds. No timer fires when the interval elapses. The `EnvironmentWorker` looks at it only after a call to a tool that runs in your sandbox, for instance `bash`, `read`, or a custom tool, and it does so whether or not that call involved a memory file.